**I need code to run just before the user's message reaches the model, and again once the agent is done with its turn. Which Claude Agent SDK events are those?**

They are the hook events `UserPromptSubmit` and `Stop`. Hooks are functions that the Claude Agent SDK calls on lifecycle events, and these two sit at opposite ends of a turn.

`UserPromptSubmit` fires when a user message is about to go to the model. It is commonly used to inject context or for audit logging, so a hook that adds background text or records incoming prompts belongs there.

`Stop` fires when the agent turn completes. Cleanup and metrics are its common uses, which makes it the place for tidying up after a turn or recording measurements about it.